**`access_type` on Create User Profile**

`access_type` is an optional body parameter of Create User Profile (`POST /v1/user_profiles`) on the Claude API. It states how a platform uses the API for the customer being registered. If the request omits it, the returned profile has the default:

```json
"access_type": "application"
```

This value means the profile represents an individual end-user of the product that the platform builds on the API. The other value, `passthrough`, identifies a company that the platform resells Claude access to.